Users of an interactive-fiction app can tap any earlier message in their story and rewrite it. The app, built on Claude Opus 5.6 (`claude-opus-5-6`), resends the whole conversation each time, including the model's reasoning from previous replies. Ordinary turns work, but after some rewrites the request fails with a 400 error.

Preserved thinking explains this symptom. Adaptive thinking, in which the model decides how much to think, is always on for Claude Opus 5.6, and the reasoning that the app returns to the API travels in thinking blocks. When a request sends thinking blocks back, editing earlier turns of the conversation can return a 400 error. The two conditions to look for are an altered past turn and returned thinking blocks in the same request. The reasons are explained at https://platform.claude.com/docs/en/build-with-claude/preserved-thinking, which the developer should read before redesigning the rewrite button.